Targeted marketing is the single purpose shared by every cookie in one of Anthropic's three website cookie categories, and none of the listed cookies in it is first-party. Facebook, Reddit, TikTok, Twitter and Microsoft provide individually named cookies, and Google provides various Google Advertising cookies. Anthropic's Services can be delivered without this category, which Anthropic calls marketing cookies.